**Preflight checklist: Claude apps gateway on ECS Fargate via Terraform**

Work through this list before deploying the module in `examples/gateway/aws/terraform` of the anthropics/claude-code repository. Paths are relative to the `terraform/` directory.

**Local files**

- `../gateway.yaml`, the gateway's config, exists and is fully filled in. Create it with `cp ../gateway.yaml.example ../gateway.yaml`. Terraform reads it, and a precondition rejects any leftover `REPLACE_ME`. Git ignores this file; only the `.example` template is committed.
- `../claude` is the prebuilt linux-x64 Claude Code release binary, which carries the `gateway` subcommand. For a checksum-verified fetch, follow the `DIST_URL`/`DIST_SHA256` download path in `../setup.sh`.

**AWS account**

- The VPC has two or more private subnets in different availability zones, plus NAT egress.
- An ACM certificate exists for the internal gateway hostname.
- Bedrock model access is enabled in the console and the one-time use case form has been submitted. A cross-region `us.anthropic.*` profile needs access in every region it spans.
- A remote backend is ready if the deployment will be shared. Terraform state contains secrets and is never committed.

**Values in `terraform.tfvars`**

- `region`, `vpc_id`, `private_subnet_ids` and `corporate_cidr` are set.
- `acm_certificate_arn` points to the certificate for the host in `gateway.yaml`'s `public_url`. The HTTPS listener of the load balancer (ALB) serves it.
- `image_tag` is set once the image has been built and pushed.
- `oidc_client_secret` is set, and it is required. Terraform turns it into a Secrets Manager secret and a version. The ECS tasks inject `latest` of that secret when they start, and if no version exists they fail with `ResourceInitializationError`.